**Compacting at 200K for everyone on the gateway**

*Terminal sessions on our Claude apps gateway should compact at 200K tokens. Do I need each developer to approve something?*

No approval is needed. Set the auto-compact window, which controls where Claude Code compacts a session, in the managed policy's `env` block:

```yaml
managed:
  policies:
    - match: {}
      cli:
        env:
          CLAUDE_CODE_AUTO_COMPACT_WINDOW: "200000"
```

Claude Code applies `CLAUDE_CODE_AUTO_COMPACT_WINDOW` without showing the developer the security approval dialog. The variable applies to every model, including model IDs that end in `[1m]`, so developers who pick such an ID also compact at the 200K boundary. This example uses `match: {}` and the `cli` key; use your `code` block if your policies are keyed that way.